Apache License, Version 2.0 is the license that applies to contributions made to Anthropic's Go library. A contributor agrees to that licensing through the act of contributing to the repository. The term is stated in the contributing guide of the Anthropic SDK for Go, the CONTRIBUTING.md file in anthropics/anthropic-sdk-go, which points to the LICENSE file in the same repository.